A code of 2001 from the Zoom Cobrowse SDK is an authentication error, and its name is TOKEN_INVALID. A code of 9999 falls under service errors and is named UNDEFINED. Both identifications come from the zoom-cobrowse-sdk skill in the Zoom plugin for Claude, which links each of the two codes to an entry in its `troubleshooting/error-codes.md` file.